**Q: I'm an Owner on our Team plan. Is there one switch that turns off the iOS Simulator feature for the whole organization?**

Yes, if you see it. On Team and Enterprise plans, an Owner who sees the **Mobile simulators** toggle can use it. Go to **Organization settings > Claude Code** (https://claude.ai/admin-settings/claude-code) and turn the toggle off. That disables the iOS Simulator pane in Claude Code Desktop, a public beta on macOS, along with Claude's simulator tools, for the organization. Have members quit and reopen Claude Desktop to apply it right away.

The toggle doesn't block shell commands. With it off, Claude can still run commands such as `xcodebuild` and `xcrun simctl`.